The Lumin extension for Claude covers five kinds of work. It gives access to user profiles, and it lets users browse workspaces. It manages signature requests from start to finish, which means sending a request, retrieving it or canceling it. It also uploads documents on demand, and it turns content written in Markdown into PDF files.